A session's capacity of 25 child threads sets the point at which a roster stops fitting a job in Claude Managed Agents (beta). Each agent on the roster (`subagents.predefined_agents`) works in its own thread, a context-isolated event stream, and a session holds no more than 25 child threads at once. A task with more pieces than that would have to be worked through in batches. Such a task always calls for a dynamic workflow run, in which the server executes a multi-agent program in the background. Runs require the `multiagent_20261001` type, which Amazon Bedrock does not accept.